**Q: If I set my clinic's guide to `teach`, students can still get a full model document after one failed try, right?**

That's mistaken on both counts. In the `teach` posture of the draft skill in Anthropic's legal-clinic plugin (claude-for-legal repository), Claude is told not to produce the work product. It asks the student to draft the document, gives feedback, and asks leading questions when the student gets stuck.

A model paragraph appears only after two attempts, and only for the section the student is stuck on, not for the whole document. The skill also tells Claude to track what the student got right and wrong, so that you as supervisor can see progress.